`skipAutoPermissionPrompt` is a Boolean Claude Code setting with no effect in v2.1.353 and later. Those versions still accept the key, so you don't have to remove it from your settings file. On v2.1.352 or earlier, `true` skips the one-time terminal notice that follows when you or your organization turns on auto mode.

```json
{
  "skipAutoPermissionPrompt": true
}
```

Its scope is user or managed settings, and a repository can't set it for you. The default is unset.